**Our design depends on MCP tunnels and linked billing. Any blockers on Claude via Google Cloud?**

Both are blockers on Claude Models on Google Cloud (Anthropic managed). MCP tunnels aren't available there, and neither is linked billing (beta). Two other betas are also unsupported: workload authorization grants and signing in with Claude. For signing in with Claude there is a stated alternative, which is to create your app in an organization on the first-party Claude API. Don't confuse MCP tunnels with the MCP connector: the connector (beta) is available on this offering, while tunnels are not.